# Review: Windows onboarding notes for Claude Code

A teammate proposed this text for installing the Claude Code CLI:

```text
1. Open any terminal and run:
   irm https://claude.ai/install.ps1 | iex
2. Or use WinGet, which keeps itself current:
   winget install Anthropic.ClaudeCode
3. Everyone, including WSL users, must install Git for Windows.
```

**Step 1: "any terminal" is wrong.** The `irm` line is the native install command for PowerShell. In CMD it fails with `'irm' is not recognized as an internal or external command`. Add the CMD version:

```batch
curl -fsSL https://claude.ai/install.cmd -o install.cmd && install.cmd && del install.cmd
```

Readers also need to know which shell they have. A prompt that shows `PS C:\` is PowerShell, while `C:\` without the `PS` is CMD. Mention the reverse error too: someone who pastes the CMD line into PowerShell gets `The token '&&' is not a valid statement separator` and should run the `irm` line.

**Step 2: the command is right, the claim is not.** A WinGet installation of Claude Code does not auto-update. Tell WinGet users to run this periodically to get the latest features and security fixes:

```powershell
winget upgrade Anthropic.ClaudeCode
```

**Step 3: overstated twice.** Git for Windows is a recommendation for native Windows, where it allows Claude Code to use the Bash tool. If it is absent, Claude Code uses PowerShell as the shell tool instead. People working in WSL (Windows Subsystem for Linux) do not need it. Suggested wording: "On native Windows, we recommend Git for Windows so Claude Code can use the Bash tool. WSL users can skip it."